Starting a self-hosted Claude Managed Agents worker by hand on a machine with valuable files would give the agent the worker's own access to those files. Use a throwaway container or VM instead, with nothing inside that needs protecting. Alternatively, let the `cma-sandboxes` Helm chart or the Docker Compose stack give each session's worker its own pod or container. The surroundings matter because the worker does not isolate the agent's shell: the `bash` tool is a real one, with the worker process's permissions and network access.